**Can I call my Skill "Claude_PDF Helper"?**

*I'd like the name to show that it's for Claude. Any naming restrictions for Agent Skills?*

That name isn't valid. The `name` field in the YAML frontmatter of `SKILL.md` follows four rules:

- It has a maximum of 64 characters.
- It may contain only lowercase letters, numbers, and hyphens.
- It cannot contain XML tags.
- It cannot contain the reserved words `anthropic` or `claude`.

Your candidate uses uppercase letters, an underscore and a space, all outside the allowed characters. Lowercasing and hyphenating it to `claude-pdf-helper` would still fail, because it contains the reserved word `claude`. A name like this one meets all four rules:

```yaml
name: processing-pdfs
```